**Security asked us to run our Claude Managed Agents self-hosted worker as an unprivileged user. Which filesystem access does it need for memory stores?**

That user has to be able to create directories under `/mnt/memory`. Create `/mnt/memory` on the host and `chown` it to the account the worker runs as.

Without that access, the worker can't mount the store. Its log then contains `cannot create the memory store's folder` along with `the worker host must make this mount path writable`.

macOS is the exception. It has its own host preparation steps, so follow those on a Mac in place of the create-and-`chown` fix. Managed Agents is in beta (header `managed-agents-2026-04-01`).